Tickets reach Samir, an IT administrator and Owner on Claude Enterprise: linked tools are blocked, GitHub is disconnected, and desktop add-ons have vanished. His organization has just moved from the chat-only HIPAA configuration to the unified HIPAA configuration, and that move turns these off. Each is restored in Organization settings:

- **Connectors whose terms no Owner has accepted** turn off, and their tool permissions become Blocked. Under Connectors, handle one connector at a time: accept the terms, then set tool permissions again.
- **The built-in GitHub integration** turns off even if an Owner accepted its terms. Restore it under Connectors.
- **Desktop extensions with unaccepted terms** leave the allowlist. Add each again in Connectors > Desktop extension allowlist.
- **Network egress** turns off unless an Owner accepted its terms. The domain list is kept. Use Capabilities > Code execution.

Turning one on doesn't change whether the Business Associate Agreement covers it.